The Claude Fable 5.2 migration guide describes `drop_block` as a stopgap. `drop_block` is the opt-in Claude API behavior that discards `thinking` blocks failing the preserved-thinking check, where the default under enforcement is a 400 error. It lets requests avoid that error, but the reasoning in the discarded blocks is lost silently, and Claude Fable 5.2 re-creating it can increase output tokens.